**A blank line in the config template**

Three contractors are building a chess club's game-annotation tool. The club secretary finished the Google Cloud setup and granted them `roles/claude.user`, yet their shared configuration file still has one empty field that none of them can fill.

The missing value is the workspace ID. Everyone who calls Claude Models on Google Cloud (Anthropic managed) needs it, and it is found in the Claude Console. The contractors' role lets them send messages, but of the predefined roles only `roles/claude.admin` opens the Claude Console.

The secretary clicks **Open Claude Console** on the Claude page in the Google Cloud console, finds the workspace ID, copies it and sends it to all three. Doing this during the first Console visit makes it part of setup.